Anthropic's cookbook includes a worked example of flattening, in which a tool loop was turned into one Claude API batch request by pre-fetching its inputs up front. Two results came out of it. Cost fell to roughly half that of the interactive configuration, which ran the tool calls live. Quality was less stable: the flattened run held its pass rate (the share of tasks passing the evaluation) less firmly. The figure is directional and came from that workload, so another project has to measure its own result.